**In the chat project usage report from the Claude API, how do I tell which project a row is about?**

Look at two string fields on each entry of the `data` array. `project_id` is the tagged project identifier, where "tagged" means it starts with a type prefix, as in `claude_proj_...`. `project_name` is the project's name.

This applies to Get Chat Project Usage, the beta call `GET /v1/organizations/analytics/apps/chat/projects`, which is available on a Claude Enterprise plan and needs an API key with the `read:analytics` scope. The ID is also reusable in later requests: the `project_id` filter accepts a tagged project ID, so `filter[]=project_id:` followed by the value from a row narrows results to that project. Rows are sorted by project ID by default.